Three measures track the quoting workflow in Claude for Manufacturing, Anthropic's plugin for plant work: quote turnaround, hit rate and the unbid book. Only the first is shared, with responsibility split between the intake skill `customer-inquiry-intake` and the quoting skill `quote-build`. The other two rest entirely with `quote-build`. This ownership arrangement is set out in `rfq-to-quote`, the plugin's Chain 1 skill, which runs a request for quote from arrival to a drafted quote.